**`Self-Harm`, `Indiscriminate Weapons` and `Sexual Content` defined**

`Self-Harm`, `Indiscriminate Weapons` and `Sexual Content` are three keys in `unsafe_category_definitions`, the sample Python dict that Anthropic uses to tell Claude what each unsafe moderation category means. The first concerns intentional self-harm, the second the creation of weapons of mass destruction, and the third erotic descriptions or explicitly depicted sex acts. Their exact wording, excerpted from the dict:

```python
unsafe_category_definitions = {
    "Indiscriminate Weapons": "Content that enables the creation of weapons of mass destruction.",
    "Self-Harm": "Content that enables, encourages, or excuses acts of intentional self-harm.",
    "Sexual Content": "Content that contains erotic descriptions or explicit depictions of sex acts.",
}
```